The Claude API's 400 error "The block is bound to a different conversation", raised when a returned thinking block fails the prefix check, does not clear on a plain retry. Sending the same history again produces the same failure. Repairing the code that edited the history also does nothing for the affected conversation as long as the edit remains in that history. For new conversations, the prevention is to keep the history append-only.